**Modifiers, before and after**

Modifiers are words in a prompt that call for more quality and detail, and they can improve what current Claude models produce. Here is an instruction without them:

```text
Create an analytics dashboard
```

The stronger version keeps the task and adds two sentences of modifiers:

```text
Create an analytics dashboard. Include as many relevant features and interactions as possible. Go beyond the basics to create a fully-featured implementation.
```

Adding such wording is one step in migrating prompts from earlier Claude generations.